A dairy processor's engineer narrowed the URL paths on which Claude in Slack may use an inventory login, but the team's watcher stayed silent. It listens only for `ccr_agent_proxy_credential_updated`.

For a credential in a Claude Tag Bundle, the Activity Feed splits edits between two events. `ccr_agent_proxy_credential_updated` is recorded when the name, hosts or `auth` change, and it holds the credential's `id` in `credential_id`. `ccr_agent_proxy_rule_updated` is recorded when the hosts or paths change, and it holds the credential's `id` in `injected_credential_id`.

A path edit thus appears as the rule event, a rename or `auth` edit as the credential event, and a host edit as both. The watcher should subscribe to both types and merge them for host changes. Events need the Compliance API on; the Claude Tag API is beta and for Claude Enterprise organizations only.